# Worked example: updating a plugin in the middle of a Claude Code conversation

Dana has a long Claude Code conversation open in an interactive terminal. In a second terminal she uses a `claude plugin` command to update a plugin, and the new version adds an MCP server.

Had she made a change in the `/plugin` panel, Claude Code would have reloaded plugins when she closed the panel. This change came from outside it, so she types the command herself:

```text
/reload-plugins
```

Claude Code declines to apply the reload. Adding a plugin MCP server here would invalidate the prompt cache, and the printed line explains that her next message would re-read the whole conversation instead of using the cache. Removing a plugin MCP server, or adding or removing the `LSP` tool, is held back under the same condition. Dana wants the new server now, so she overrides the check:

```text
/reload-plugins force
```

The bare word `force` is accepted in place of `--force`. Either spelling applies the reload despite the cache invalidation.

The updated plugin was also missing two dependencies that Claude Code could resolve. Claude Code installed them, and the applied reload's summary includes a part of the form `(+ N dependencies: <names>) resolved`. A summary reading `installed but not applied` would have called for `/reload-plugins --force`.

Finally, Dana compares the counts with the plugin's contents. Her only plugin has two `SKILL.md` skills and three `commands/` entries, and the summary reports five skills because both kinds are counted. The agents figure exceeds what the plugin ships, since it counts all agents loaded in the session, including those from outside plugins.